**When a developer switches to a personal login**

An engineering manager at a design agency learns that one of her front-end developers finds the company's tool restrictions annoying and has started logging in with the account he uses at home. She wants to know what happens to the company rules and which setting addresses it.

When a developer signs in to Claude Code with their own Claude account, Claude Code ends the organization sign-in and removes the stored copy of the Enterprise Admin Console settings from the computer. Two keys in the computer's managed settings look relevant, but only one helps: `forceLoginOrgUUID` limits this, and `allowedAdminConsoleOrgUUIDs` doesn't.

Requiring the organization sign-in on the computer doesn't close the gap either. On such a computer, a claude.ai login still starts sessions on the Anthropic API, without the organization's settings. She should therefore ask IT to set `forceLoginOrgUUID`, knowing that its check runs on the developer's computer.